**Designing a table for model details**

An internal dashboard at a travel agency will show one row for each Claude model the company uses. Lucía, the data engineer, has been guessing at column names and wants them to match what the API sends back.

The data comes from the Get a Model endpoint of the Claude Models API, `GET /v1/models/{model_id}`, which returns a `ModelInfo` object. Its example response has eleven top-level fields:

- `id`
- `capabilities`
- `created_at`
- `deprecated_at`
- `display_name`
- `lifecycle`
- `line`
- `max_input_tokens`
- `max_tokens`
- `retires_at`
- `type`

In that example `type` has the value `"model"`, the fields `created_at`, `deprecated_at` and `retires_at` hold timestamps, and `max_input_tokens` and `max_tokens` hold numbers. The `capabilities` field is a nested object rather than a single value, so Lucía stores it as JSON or spreads it over further columns.